# Questions and answers: the early checkpoints in Skill 9

*Skill 9 is the complete workflow of the scientific-problem-selection skill, part of the Bio-Research plugin in Anthropic's knowledge-work-plugins GitHub repository.*

**Is the workflow a straight line?**
On paper it is a sequence from a vague idea to a rigorous project ready to execute. Skills 1 through 6 produce, in order, a Problem Ideation Document, a Risk Assessment Matrix, an Impact Assessment Document, a Parameter Strategy Document, a Decision Tree Map and an Adversity Playbook. A Problem Inversion Analysis (Skill 7) follows if needed, and Skill 8 delivers an Integrated Project Plan plus Communication Materials. Checkpoints, the questions that close a phase, can send the user back.

**What does the ideation checkpoint test?**
Phase 2 includes a PubMed search covering precedents and adjacent work, the problem's generality, methodological advances and competition level. Its checkpoint asks, "Do you have a clear, specific idea that excites you?" If not, the user iterates on intuition pumps, the ideation step of Skill 1.

**When does risk force a restart?**
Phase 3 scores assumptions for risk from 1 to 5, and its checkpoint asks whether the risk profile is acceptable. When risk-5 assumptions are more than 2 years out, the user returns to Skill 1 to reframe.

**What is the bar for impact?**
The Phase 4 checkpoint requires a MEDIUM-HIGH score on at least one axis of the project's optimization function. Falling short on both means going back to Skill 1 to find a higher-impact angle.

**Does the framework warn users about this?**
It does, in the preparation phase. Skill 9 says it will challenge assumptions, that the first idea may need major revision, and that learning this now beats learning it after 2 years. It adds that the process depends on intellectual honesty and rigor.